When the Claude API sends an error in the middle of a stream, as an error event, the latest SDKs deliver it as a single type per language regardless of the kind of error. Rust code receives `StreamError::Event`, and Go code gets `*anthropic.Error`. Java and C# throw `SseException` and `AnthropicSseException` respectively. A PHP handler catches `APIStatusException`, a TypeScript handler catches `APIError`, and a Python handler catches `APIStatusError`.